Environment variables on a Claude Code cloud environment are readable by anyone who uses that environment. Because of this, an Anthropic-hosted environment offers a better home for an API key that Anthropic's agent proxy can attach to a request: save it as a network secret instead. A network secret is held outside the session's VM and added to requests for the hosts you list. Certain requests, such as those to GitHub, never get a secret.